A chief operating officer at a regional bank has two department heads asking for AI agents. One leads the client-facing research team and the other leads the back office. He wants to know whether ready-made starting points exist for both.

Anthropic's ten pre-built finance agent reference architectures, which are customizable templates bundling the skills, tools, and data connections for a workflow, are split into two groups of five.

The research and client coverage group contains Pitch builder, Meeting preparer, Earnings reviewer, Model builder, and Market researcher. These are the ones to show the research head.

The finance and operations group contains General ledger reconciler, KYC screener, Month-end closer, Statement auditor, and Valuation reviewer. These match the back office.

Each department can take the templates from its group and customize them to the bank's modeling standards, data sources, and review steps.